Sending a test email is the opening move when a risk detection email was due from a self-hosted Claude Managed Agents server but never reached you. Pair the test with a server log search for `refused some addresses` and `risk detection email`. If messages do arrive but give readers no link to the console, the server needs a setting: give `console.url` a value, and then apply the change.